**Splitting a vendor comparison by question**

What each vendor costs, which features carry an extra charge, how long the contract binds the buyer, and what integrations and help are available are four separate questions. Claude gave each its own spreadsheet tab when comparing PayFlow Pro, TeamSync HR and WorkForce Central in the payroll example on Claude Academy. The tabs were named Pricing Comparison, Features Matrix, Contract Terms, and Integration & Support, with Features Matrix setting included features against paid add-ons.